`input_transformations` lists, in a Claude API response, the thinking blocks that the API dropped or let through. Thinking blocks hold Claude's reasoning from earlier turns, and on models with preserved thinking, such as Claude Fable 5.1 or Claude Haiku 5.5, the model can't always use the ones your code sends back. Reading this part of the response shows how the API handled the blocks in that request.